**We retired a skill and a memory store, but both still exist on the API**

*I removed their files from the repo, ran `ant apply`, and only got a warning. Did it fail?*

Nothing failed. `ant apply`, the `ant` CLI command that syncs Claude API resources with files in your repository, doesn't treat a missing file as an instruction to remove anything. It warns you and leaves the resource in place. To remove resources whose files are gone, add `--prune`:

```bash
ant apply --prune
```

Your two resources get different treatment. Pruning archives the memory store, as it would an agent, environment, deployment or vault. The skill is the exception: pruning deletes it. Until a run includes `--prune`, both stay on the Claude API.